`templates/paging-log.md` is a file in Anthropic's On-Call Kit, the GitHub repository anthropics/oncall-kit, which puts Claude in a team's incident channel. The file is a template for a paging log covering one month, and its title line carries a month placeholder:

```
# paging-log.md — {{YYYY-MM}}
```

Under rule 3a of the kit's CLAUDE.md, Claude is to append an entry to this log on every page or no-page decision. A decision not to page anyone is therefore recorded just as a decision to page is.